A freelance developer has a client demo in an hour, and the messages her app should post into Zoom chat are not arriving. She is tempted to step through every line of code, but a quick checklist may find the fault sooner.

The Team Chat 5-Minute Preflight Runbook is written for this moment. It is the file `skills/team-chat/RUNBOOK.md` in the partner-built Zoom plugin for Claude, found in the GitHub repository anthropics/knowledge-work-plugins. It is meant to be used before deep debugging, and it catches the most common Zoom Team Chat integration failures fast. Its eight parts cover the integration type, the OAuth endpoints, runtime env loading, app routes and the reverse proxy, curl probes, browser blockers, the user OAuth callback flow, and a fast decision tree. She works through those first and digs into her code only if the checks pass.